**`order=desc` on very large local sessions**

`order=desc` makes the Compliance API local session messages endpoint (Claude Enterprise) return messages newest first. On a very large session, such a request can fail with a 400 saying the page is too large to read. Rather than retrying, read the session oldest first from its first page, sending neither `order` nor `page`, with a client request timeout of at least 5 minutes. An oldest-first page can still hit the same error.

```bash
curl --fail-with-body -sS --max-time 300 \
  "https://api.anthropic.com/v1/compliance/apps/sessions/local/$SESSION_ID/messages" \
  -H "x-api-key: $ANTHROPIC_COMPLIANCE_ACCESS_KEY" \
  -H "anthropic-version: 2026-10-21"
```